A live CAD connection produces 3,000 design variants as easily as 30, so the Claude for Manufacturing plugin displays the resulting variant count and holds until the user approves it. Nothing is run before that yes. Once the batch is generated, variants that failed to regenerate are not dropped; they come out with the rest, formatted for `trade-study-report`, the skill that ranks design options. Both the count check and the output format belong to the `design-space-explore` skill.